**Worked example: a "folded in vs kept" test on a support agent**

Consider a hypothetical support agent whose coordinator calls a returns subagent, a separate agent with its own context window, tools and instructions. The central team already has an end-to-end eval, a set of tasks that scores the whole agent. It wants to know whether returns should remain a subagent, and it follows the guidance in Anthropic's October 22, 2026 article on folding subagents.

The team converts the subagent's prompt into a skill and its API calls into tools for the main agent. It makes no other change yet. Next it runs the Claude API skill for iterating against an existing eval:

```
/claude-api hillclimb
```

As the article describes for its "folded in vs kept" comparison, the skill iterates on the new skill and tool descriptions. The team then sees whether the folded version matches or beats the original subagent.

Once that question is settled, the team starts a separate change and runs a second skill on its system prompt:

```
/claude-api prompt-audit
```

The aim is to find rules that were added for an earlier model and now leave the agent slower or more rigid. The returns team's DRI (directly responsible individual) can run the same command on that team's own skills and tool descriptions.

Keeping the fold and the prompt cleanup apart follows the principle the article states: measure, change one thing at a time, and keep what holds up. Anthropic ranks that principle above any one architecture because its best-practice guidance evolves as models evolve.